**The quarterly update routine for a Claude-built dashboard**

The quarterly routine is the stage that follows an organization's first program dashboard made with Claude. In this stage the organization gets comfortable with regular updates and lets the dashboard become part of what it does every quarter. The condition for moving on is that updating feels effortless. Only at that point should the organization expand, and the expansion can take three forms: additional programs, more sophisticated analysis, or audience-specific reports.